Hannah runs the office of a landscaping firm and keeps the seasonal staffing numbers. Her worry about letting an assistant touch a spreadsheet is practical: if figures change, she wants to see which ones changed without comparing two versions row by row.

Claude Sheets, released in beta on November 10, 2026, addresses that worry in the way Claude makes its edits. Claude works directly in the cells of the sheet, and it outlines each change it makes. Anthropic's stated reason for the outlines is that the user can follow what Claude did.

So when Hannah asks Claude to revise a budget that it built for her in Claude Sheets, the revisions appear in the cells themselves. She can look for the outlined changes and check each one against what she asked for.